**Who decides on an MCP tool call that a hook allowed?**

The classifier or a permission prompt makes the decision, even though a hook has said to allow the MCP tool call, because the hook's allow is treated as no answer. This applies in one setting: auto mode in Cowork cloud sessions. Claude Code introduced the behavior there in version 2.1.314.